**When I ask Claude for something in Slack, is it acting as me or as some shared account?**

That depends on where you ask. With Claude Tag, the Slack integration in beta for Team and Enterprise plans, work done in a channel is attributed to your organization's Claude identity, not to you personally. There Claude uses the tools and access an admin configured for that channel. A direct message is different: that work runs on your own Claude account, with the capabilities you've turned on yourself, such as web search and your connected tools. So tag @Claude in a channel for organization-attributed work, and message it privately for work under your account.